**Reading an existing access group from infrastructure code**

Priya, a platform engineer at a logistics company, keeps her organization's Anthropic setup in Terraform. She wants her configuration to look up a group that already exists and read its details.

The Anthropic Terraform provider includes a data source for this, `anthropic_beta_rbac_group`. A data source reads information rather than managing it, and this one reads an RBAC (role-based access control) Group. Its only required argument is `rbac_group_id`, a String holding the ID of the RBAC Group:

```hcl
data "anthropic_beta_rbac_group" "example" {
  rbac_group_id = "<ID of the RBAC Group>"
}
```

Priya needs the group's ID and no other argument. The provider is public beta pre-release software, and Anthropic warns that continued development may bring breaking changes that require updates to her configuration.